**Why a `which` command can trigger a permission prompt**

A permission request that appears in Claude Code ahead of a `which` command points to the flags on that command. Flags outside a lookup/display set cause the prompt. The behavior belongs to the Bash tool and dates from November 6, 2026, when version 2.1.319 changed the tool to ask before running `which` with such flags.